**Securing Zoom OAuth in mobile and single-page apps**

Mobile apps and single-page apps (SPAs) that use Zoom OAuth are the app types named in the last of five best practices in the partner-built Zoom plugin's state-parameter guide, located in Anthropic's knowledge-work-plugins repository. For them the guide advises adding a second protection to the `state` parameter, which prevents Cross-Site Request Forgery. That second protection guards the authorization code against interception, and its name is PKCE.